A recruiting-software team wants to know, a year from now, whether today's records of Anthropic access still read the same. Their daily check alone will not answer that, since `axt-verify run` re-reads only the last 7 days of the Activity Feed by default.

The answer is to retain the Access Transparency events they export. Those files are valid input to Anthropic's open-source verifier, which proves at any later date that the copies are still committed in the transparency log (beta) under its current checkpoint, the latest signed commitment to all entries:

```bash
axt-verify --org <organization UUID> events june-export
```

`events FILE` never re-reads the feed, so it cannot show what the feed serves now. For that, re-export the same range and compare it with the retained export, which acts as the reference.